Writing the `anthropic-user-profile-id` header by hand isn't necessary when you call the Claude API through an SDK or the `ant` CLI, since they add it once you supply the end customer's user profile ID. On the command line the flag is `--user-profile-id`. The option is `UserProfileID` in Go and C#, `userProfileID` in PHP and `.userProfileId()` in Java. Python names the argument `user_profile_id`:

```python
client = anthropic.Anthropic()

message = client.messages.create(
    model="claude-opus-5-6",
    max_tokens=1024,
    messages=[{"role": "user", "content": "Summarize this order."}],
    user_profile_id="uprof_011CZkZCu8hGbp5mYRQgUmz9",
)
```